**Need to draw a tree of a session's threads. Which field marks the root, and which marks workflow workers?**

Two fields on each `SessionThread` answer that in Claude Managed Agents (beta). Fetch the threads with `GET /v1/sessions/{sid}/threads`, or with the Python SDK:

```python
client.beta.sessions.threads.list(session_id)
```

The root is the primary thread, meaning the session-level event stream that shows the coordinator's trace. It is included in the result, and its `parent_thread_id` is null. Threads that belong to a dynamic workflow run have a non-null `workflow_run_id`, while that field is null on every other thread, the primary one included. If your tree or a counter should show only delegated work, filter out the entry whose `parent_thread_id` is null.